**My understanding is that I never need to deal with a `subTxId` myself when matching invoices in the TRES plugin. True?**

True. The tres-invoice-bill-matching skill in the TRES Finance plugin for Claude Code tells Claude never to show internal IDs like `subTxId`, the identifier of a sub-transaction in the TRES ledger, because they are meaningless to users. Claude is instructed to hold the `subTxId` internally for the mutation that applies the match, and to refer to the transaction by its hash in all user-visible output. The hash is the identifier you recognize, so candidate transactions are listed with it in truncated form, such as `0xabcd…1234`.